**When Claude onboards a new client through the Referent plugin, does it sign off on the engagement letter itself?**

It does not. The Referent plugin's matter-intake skill prepares an engagement letter for the lawyer to sign, so the signature stays with the lawyer. That letter is the last item in the skill's listed intake work, which handles both new clients and new matters in Referent. Ahead of it come a conflicts check, party capture, the scope and fee terms, and opening the matter. matter-intake is one of four skills in the Referent plugin on the Claude marketplace, alongside billing-prep, matter-brief and time-entry.